# The `vertex` upstream: project, region and endpoint

A Claude apps gateway reaches Google Cloud's Agent Platform through an `upstreams` entry in `gateway.yaml` whose provider is `vertex`. The entry answers a few questions: which project the requests belong to, where they are served, and which credentials accompany them.

```yaml
upstreams:
  - provider: vertex
    region: us-east5
    project_id: example-prod
    auth: {}   # Application Default Credentials
```

The empty `auth` block is the preferred way to authenticate. A service account key file is the alternative.

The `region` field has two modes. A specific region, such as `us-east5`, pins every request to that region. Claude models publish to particular regions, and the model card in Model Garden lists them, so a pinned deployment has to choose a region that supports the models it wants. The value `global` selects the Agent Platform's global endpoint instead. Google then routes each request to an available region, and you no longer track per-region model availability.

For Private Service Connect, `base_url` replaces the aiplatform endpoint:

```yaml
    base_url: https://us-east5-aiplatform-<endpoint-name>.p.googleapis.com/v1
```

Three pieces of setup happen on the Google Cloud side. The project needs Google Cloud's Agent Platform API, `aiplatform.googleapis.com`, enabled. The gateway's service account needs `roles/aiplatform.user` on the project, although a custom role that includes `aiplatform.endpoints.predict` also serves. The Claude models themselves must be enabled for the project in Model Garden.